# Pull request: require approval for the support agent's tools

**Summary.** This PR changes the Claude Managed Agents definition in `agents/support.md` so that calls to its toolset wait for approval. The repo syncs through `ant apply` from Anthropic's `ant` CLI (2.18.0 or later).

**Diff.**

```diff
 tools:
   - type: agent_toolset_20260401
-    default_config: {permission_policy: {type: auto}}
+    default_config: {permission_policy: {type: always_ask}}
```

**What merging does.** Editing the file and re-running `ant apply` is the whole update procedure. The support agent receives a new version, and the deployment that references it is updated in that same run, so this PR needs no second change.

**How it ships.** CI has already posted the output of this command on the PR, which changes nothing:

```sh
ant apply --dry-run agents environments deployments
```

The applying variant, `ant apply --yes agents environments deployments`, runs only on push to the default branch, where the merge counts as approval. The job then commits `claude-lock.json`, the file that records each resource's ID. Reviewers, approving and merging this PR approves that plan.

**Rollback.** Restore the `{type: auto}` line in full. Do not roll back by deleting `permission_policy` or `default_config`, or by writing `{}`. A key inside a field is changed or reset only by writing out the complete value, default or not. After a deletion, `ant apply` can print no change while `always_ask` stays in force, and a later unrelated update to the agent can put the key back to its default without a line in the plan. Only `metadata` keys are removed by deleting them.

**Reviewer checklist.**
- [ ] The dry-run plan lists the support agent and nothing unexpected.
- [ ] The policy value is written out in full.